**Where do I tell the Claude API which version of the API I'm coding against? I looked for a `version` field to put next to `model` in the JSON and I'm not sure that's right.**

The version travels in a header, not in the JSON body. On a raw HTTP call to the Claude API, set `anthropic-version` to `2026-10-21`. The header is required, so include it on each request you build by hand. The cURL form is `-H "anthropic-version: 2026-10-21"`, shown here in a streaming request to Claude Opus 5.6:

```bash
curl https://api.anthropic.com/v1/messages \
  -H "Content-Type: application/json" \
  -H "x-api-key: $ANTHROPIC_API_KEY" \
  -H "anthropic-version: 2026-10-21" \
  -d '{
    "model": "claude-opus-5-6",
    "max_tokens": 64000,
    "stream": true,
    "messages": [{"role": "user", "content": "Write a haiku"}]
  }'
```